**Customizing a plugin skill in Claude Cowork**

A plugin skill in Claude Cowork, such as `/performance-review` from the Human Resources plugin, is a starting point. Users can customize it with their own practices and expertise, or save the work from a task as a skill of their own. One prompt covers either route:

```
Make what we've done in this task so far into a skill, or edit the /performance-review skill with my feedback.
```

From then on, the skill runs with the user's standards.